**Keeping one matter's files out of another (product-legal plugin)**

Confidentiality between client engagements is the stated reason for one setting in Anthropic's claude-for-legal product-legal plugin. The matter-workspace skill lays down the rule: a skill at work in one engagement's folder, matter A, does not read anything in `matters/B/` for any different matter B as long as the setting is `off`. That is also the value it starts with. The setting lives in the practice-level CLAUDE.md, the plugin's practice profile, as the `Cross-matter context:` flag.